A test engineer's old-versus-new comparison keeps failing on values like five-point-zero: Python writes the decimal, the TypeScript port drops it. He cannot tell whom to blame.

The run1-toml difference report in Anthropic's code-migration-kit-with-claude-code repository met this when porting toml 0.10.2's encoder, and ruled "both defensible". Both TypeScript translations emitted `5` where Python emits `5.0`. The report judged the loss inherent to the JavaScript number model, with identical behavior in both. The only difference was that Translation A (rulebook) flagged the divergence, while Translation B (scratch) left it unflagged.

The rulebook's S2 section collapsed int and float to `number` without stating this consequence. The report said the rulebook should declare the loss accepted, so that the parity harness, which compares behavior against the original, can normalize it. This became Amendment 4.